A film studio's tool draws arrows between agents that break down a script. The developer reads the props helper's events, looks for anything "sent" to find its assignment, and comes back without it.

Claude Managed Agents (beta) names message events from the viewpoint of the session thread whose stream shows them. `agent.thread_message_received` means that a message from another thread arrived on this thread. `agent.thread_message_sent` means that this thread was the sender.

The props helper did not send its assignment; it got it. A task delegated by the primary thread's agent therefore shows up on the child's own stream as `agent.thread_message_received`. On the primary thread, a task going out to a subagent is `agent.thread_message_sent`. The arrow-drawing code needs two inputs for each event: the event type and the thread whose stream it came from.